**Program Status Protocol (OSC 7501) reports in Claude Code 2.1.326**

Program Status Protocol reports, also identified as OSC 7501, convey the status of a Claude Code session. Version 2.1.326 (November 16, 2026) expanded them to list background commands, monitors and MCP tasks. A session that was waiting on any of these was reported as working, where it had earlier been shown as done.